A Go service that summarizes deployment logs rebuilds past conversation turns by hand, filling in a struct with a role and some content blocks. With v2 of the Claude API's Go SDK, those literals no longer match the type.

In v1, `MessageParam` was one struct with `Role` and `Content` fields. The v2 type is a union with a field per role: `OfUser` takes a `*UserMessageParam`, `OfAssistant` takes an `*AssistantMessageParam`, and `OfSystem` takes a `*SystemMessageParam`. The beta type `BetaMessageParam` follows the same pattern.

To rewrite a literal, set the field for the role and omit `Role`, because every role type marshals its own value:

```go
// Before
anthropic.MessageParam{
	Role:    anthropic.MessageParamRoleAssistant,
	Content: blocks,
}

// After
anthropic.MessageParam{OfAssistant: &anthropic.AssistantMessageParam{
	Content: blocks,
}}
```

A user turn is built the same way, with `OfUser` and `UserMessageParam`.